The quarterly tax estimate for Helen's pet grooming shop is now with her accountant, assumptions spelled out. She would like next quarter's figure to rest on cleaner numbers and asks what she ought to do next.

The tax-season-organizer skill in Anthropic's small-business plugin names a natural next step once the estimate or 1099 package has been delivered: "close the month," which runs `/close-month`. The reason the skill gives is that closing the month keeps the next estimate running on reconciled numbers instead of the raw register. For Helen, this means that the following estimate would draw on books that have been closed and reconciled rather than on unchecked entries. She can take the offer by saying "close the month" to Claude. The skill also tells Claude to skip any offer she already declined in that session, so a refusal earlier in the conversation would be respected.